**Comparison: Claude Managed Agents without memory and with it**

Agents built on Claude Managed Agents work in sessions, and Anthropic's memory feature, announced in public beta, changes what passes from one session to the next. Anthropic's changelog sets the feature against an agent that begins from nothing every time.

| Question | Without memory | With memory |
|---|---|---|
| Where does a new session begin? | From zero each time | With what the agent kept from an earlier session |
| Is what the agent learned available next time? | No, it does not carry over | Yes, the agent can keep it and use it in the next session |

Carrying knowledge across sessions relies on tools Claude already has. Memory is mounted onto a filesystem, and Claude writes to it and reads from it using bash and code execution, the same tools it uses for the rest of its agentic work.

The file-based design also gives developers a role. Each memory is stored as a file, and Anthropic names three things a developer can do as a result:

1. Export the memories.
2. Manage them through the API.
3. Decide what an agent keeps.

The two sides meet at the files. Claude works with them through its bash and code execution tools, while the developer works with them by exporting them, managing them over the API, and choosing which ones the agent retains for later sessions.